Before approving a new tool, an IT administrator at an architecture firm has two questions. The firm keeps project files in both SharePoint and Google Drive, so will the tool reach both? And can it alter the numbers in a cost spreadsheet? For Rockhopper MCP, listed in the Claude marketplace, the first answer is that it works on files enrolled in a Rockhopper workspace from Microsoft OneDrive, SharePoint or Google Drive, which covers both of the firm's storage locations. The condition is enrollment: a file has to be added to the workspace for Rockhopper MCP to work on it. The second answer is that Rockhopper does not edit cell data or formulas directly.